**A `504` on long Claude Desktop requests**

An error such as `504` on a slow request from third-party (3P) Claude Desktop can come from a proxy and not from the model provider. A proxy cuts the request off and returns its own error when the response runs past the time that the proxy allows. The fix covers each proxy and each load balancer along the LLM gateway route: give all of them a response timeout that exceeds the slowest complete response.